The `capabilities` object accompanies each model that the Claude Models API returns. Its entries include `thinking.types.disabled`, `thinking.types.between_tools`, `server_tools`, a top-level `code_execution` and `async_tools`. For the two thinking types, the server tools and async tools, a `supported` value of `true` is no promise that a request will succeed. A thinking setting can be rejected at an effort level that the model doesn't allow with it, an organization's settings can block a tool such as web search, and an async tool request can be refused for an organization with HIPAA readiness enabled.